**Who decides which shell runs a command?**

The worker decides when the session uses a self-hosted sandbox, where multiple `bash` calls may be open simultaneously. With a cloud environment there is no such choice, since a thread has one shell for all of its scripts. There, a command may have to wait for the running `bash` call of any script in the thread, and commands issued later may overtake one that awaits your confirmation. These are the shell rules for async tools (beta) in Claude Managed Agents.